`Claude Code's network settings, your organization's policy` appears in a `/ship` message when a setting or a policy stops the web API call that Claude Code makes to GitLab, Bitbucket, or Azure DevOps. Examples include the host being listed in `sandbox.network.deniedDomains`, and a managed domain allowlist that leaves out `api.bitbucket.org`. When a network setting is responsible, change it only with the agreement of whoever set it. In any other case, push your branch yourself.